An engineering lead at an outdoor-gear retailer is planning how the team will run its shopping agent. He worries that a safety check written for one way of running the agent will have to be rewritten, and could drift, for each of the others.

In the reference agents of the anthropics/commerce-agents repository, a trust-and-safety rule enforced inside a tool call holds on all three execution paths. The reason is structural: the three paths share one executor, the code that runs tool calls, so a check placed in a tool call runs whichever path made the call. The commerce-architecture skill of the commerce-builder plugin covers that design. The guarantee is stated for rules inside a tool call. Post-turn memory extraction has its own rule in the commerce-trust-safety skill, which names the paths it runs on: the Messages API runtimes run it, the SDK host calls the runtime, and the hosted path writes only through `save_memory`.